At a media company, an IT administrator named Sofia is planning who does what with security results. She wants two platform leads to set things up, a wider group of developers to see the results, and a few specialists to sort through the reported issues.

The version of Claude Security that Anthropic announced on October 21, 2026 added role-based access controls, which let admins make those choices. Admins choose three things: who may create projects, who may view them, and who may triage findings, that is, sort through the issues Claude Security reports. Sofia's plan lines up with them: the platform leads create projects, the developers view them, and the specialists triage. The controls came with the continuous-scanning version, released in public beta for Claude Enterprise customers.